**`anthropic-beta` versus `anthropic_beta` for turn-scoped system messages**

The beta value `mid-conversation-system-clear-at-2026-08-21` unlocks turn-scoped system messages, which are `role: "system"` entries in the Claude Messages API that reach the model for one turn through `clear_at: "next_user_message"`. The value normally travels in an HTTP header:

```text
anthropic-beta: mid-conversation-system-clear-at-2026-08-21
```

InvokeModel calls on Amazon Bedrock (`bedrock-runtime`) carry it in the request body instead:

```json
"anthropic_beta": ["mid-conversation-system-clear-at-2026-08-21"]
```

A request that omits the value is rejected with an error such as `messages.3.clear_at: Extra inputs are not permitted`, where the number is the position of the offending message.